# Configuration Review: A Draft MDM Profile for Claude Desktop on 3P

An admin drafted an MDM profile for Claude Desktop on 3P, the desktop app running against a third-party inference provider. The draft set only these keys:

```text
inferenceMaxTokensPerWindow
coworkEgressAllowedHosts
```

The admin's notes said the profile would cap the cloud bill, restrict all web fetches, and rely on model settings from Claude Enterprise, with plugin files copied to each laptop.

**Token cap.** `inferenceMaxTokensPerWindow` does nothing until `inferenceTokenWindowHours` is also set. Even then it limits each user's tokens per window on each device and ignores cached tokens, so it cannot cap the provider's bill. Seats and claude.ai spend limits do not exist here; budgets, alerts, and quotas belong to the cloud provider.

**Fetch allowlist.** `coworkEgressAllowedHosts` restricts web fetch in Cowork and Chat. Code can still fetch hosts outside the list.

**Models.** Model settings and custom roles stay in the Claude Enterprise organization. Add `inferenceModels`, which populates the model picker. Organizations on the Enterprise Admin Console can narrow it per group with a policy.

**Plugins.** Skills and plugins are distributed through configuration. The recommended method is a marketplace hosted in git or over HTTPS and referenced by `allowedPluginMarketplaces`, also settable in the console. An update then means changing one value rather than pushing files to every device.

**Staying on the profile.** The main configuration should arrive one way per device. From Claude Desktop 2.37337.0 onward, a user signing in to any organization that uses the console can take the device off its managed profile. Set `deploymentMode` to `3p`, plus `disableDeploymentModeChooser` for devices before 4.16336.0. To permit only your organization, set `forceLoginOrgUUID`, which is compatible with the console.